Identity provider names are public on a split domain, which is one domain routed through several providers. When users at the domain can choose between two or more identity providers at Claude sign-in, anyone who knows the domain can see the names, even without an account. With "Only people in its SCIM directory" on, anyone can also tell whether an email address belongs to that directory by typing it on the sign-in page. Split domains are in beta for parent organizations enrolled in centralized management, on Enterprise plans and Claude Platform.